**`BetaAutoResumeMiddleware` and refusals**

`BetaAutoResumeMiddleware`, which finishes early-stopped turns in the Anthropic Python SDK, cannot be combined with `BetaRefusalFallbackMiddleware`. A client that resumes turns automatically handles refusals through the `fallbacks` request parameter instead, where that parameter is available.

The parameter has a limit of its own in this setup: once a turn resumes, fallbacks are not tried.